The Accessing GitHub requests of Claude Managed Agents, described at https://platform.claude.com/docs/en/managed-agents/github, cover attaching repositories and rotating tokens from your client. They are valid against a self-hosted Claude Managed Agents server as well. Token rotation is among the requests that work there, so replacing a repository's access token on your own server follows the same GitHub access requests.